A greeting-card generator has a slider labeled "safe to wild." Behind it, the app adjusts the numeric request options that govern how random the model's word choices are. When the solo developer adds Claude Opus 5.6 (`claude-opus-5-6`) as a premium option, requests that carry the slider's values return a 400 error.

Options of that kind are sampling parameters, and they belong to the group of settings that can return a 400 error on a request to Claude Opus 5.6. Forced tool use and prefill are in the same group.

The place to check is the "Request requirements" part of the Claude Opus 5.6 migration guide: https://platform.claude.com/docs/en/models/opus-5-6/migration-guide#request-requirements. The developer compares what the slider sends with that guidance. Claude can also be asked to carry out the move:

```text
/claude-api migrate this project to claude-opus-5-6
```